**Q: Our org enforces sign-in for Claude Code. On one Windows machine the admin's managed settings can't be read, and Claude Code quits at launch. Shouldn't the per-user registry settings be enough to let it start?**

They aren't enough. Claude Code 2.1.247 (August 26, 2026) changed organization sign-in enforcement so that Claude Code exits at start when the administrator's managed settings cannot be read. The exit happens even if per-user Windows registry settings exist, and even if host-supplied settings exist.

What you're seeing on that machine matches the behavior introduced in 2.1.247. Adding or editing per-user registry values doesn't address the condition that triggers the exit, because the trigger is the unreadable administrator settings. Work on making those managed settings readable.